**Demo for a prospect failed before launch**

*So we ran a linked billing demo with a prospect yesterday, app not published yet. They clicked the button back to our app and we got `access_denied`. It worked for our own testers. What's different about them?*

Check whether they're on the app's **Test users** list. Until a Claude Platform OAuth app (beta) is live, a person missing from that list can't link it. When they click the button that returns to your app, your redirect URI receives `error=access_denied` with your `state` value, and the description reads `the user declined the request` even though they didn't decline. Either add the prospect as a test user or publish the app, then send them to approve with a new pushed authorization request.